**Q: I wrote `stream, err := ...StreamEvents(...)` for a session thread and Go complains about an assignment mismatch. Also, the endpoint is `.../events/stream`, right?**

Both assumptions need correcting. In the Anthropic Go SDK (anthropic-sdk-go), the beta method `client.Beta.Sessions.Threads.Events.StreamEvents` returns a single value, `*ssestream.Stream[anthropic.BetaManagedAgentsStreamSessionThreadEventsUnion]`, with no separate error return. Assign it to one variable.

```go
// params is an anthropic.BetaSessionThreadEventStreamParams
stream := client.Beta.Sessions.Threads.Events.StreamEvents(ctx, threadID, params)
```

The request goes to `GET /v1/sessions/{session_id}/threads/{thread_id}/stream`, which ends in `/stream` with no `events` segment. You may be thinking of the session-level method, `client.Beta.Sessions.Events.StreamEvents`, whose path is `/v1/sessions/{session_id}/events/stream`. The thread method takes the thread ID as its positional ID.